A backend developer writes one cleanup log for everything her service deletes through the Anthropic Python SDK. Each line records the response's `id`, and her webhook handler does the same with `data.id`. She wants to know whether those fields are safe to keep using.

Both were deprecated in December 2026 in favor of fields named after the resource. Version 2.21.0 (2026-12-14) added `skill_id`, `message_batch_id` and similar fields to delete responses, added `telemetry_destination_id` to the telemetry destination delete response, and deprecated `id` on them. Version 2.23.0 (2026-12-18) did the same for Claude Tag delete responses, and 2.24.0 (2026-12-21) extended it to more delete responses.

For webhooks, 2.21.0 added named IDs such as `session_id` to event data and deprecated `data.id`. Her log should read the resource-named field in each case.